**Connector settings: Always allow, Always ask, Blocked**

Always allow, Always ask, and Blocked are the three connector settings available to a custom role on a Claude Enterprise plan. Always ask was previously called Needs approval. One setting can be applied to all connectors, or the choice can be customized per connector or per connector tool. Connectors are those the organization has added, such as Slack or Google Drive, and they are configured on the Connectors tab of the role editor.